**We're replacing the tool runner with our own loop in TypeScript. Can the `tools: [browser]` line for Claude's browser toolset stay as it is?**

That line has to change. In the Anthropic TypeScript SDK, where the browser toolset class is in beta, the tool runner accepts the driver instance directly, while a manual loop over `client.beta.messages.create` passes `browser.toJSON()`:

```typescript
// Tool runner
const runner = client.beta.messages.toolRunner({
  model: "claude-opus-5-6",
  max_tokens: 1024,
  tools: [browser],
  messages
});

// Manual loop
const response = await client.beta.messages.create({
  model: "claude-opus-5-6",
  max_tokens: 1024,
  tools: [browser.toJSON()],
  messages
});
```

Python has no such split: `tools=[browser]` works for both `tool_runner` and `create`. Once you own the loop, you also answer each call with `browser.toolResult(call)`, and the browser use tool requires you to stop running calls at a turn's first failure.